Felipe counts how often the finance team uses Claude by running a script whenever a session opens. The total is higher than it should be, and one accountant admits she often begins typing a question, changes her mind, and closes the window.

The script is a `SessionStart` hook in Claude Desktop on 3P (third-party), and the extra entries come from early start. A new session can start while the user is still typing the first message. `SessionStart` hooks and MCP servers then run even if the message is never sent, although Claude begins no turn before the user sends it. Tasks start early from version 19.56994.0, and Code sessions in an already trusted folder on the device from 19.28495.1.

No configuration key turns the early start off, so Felipe should read his count as sessions started, some of which had no message.